Questions about any address, parcel, or geography in Maryland can be answered by Claude through a set of more than 20 read-only tools. Using them takes no authentication, although each request has to originate from a US-based network. These tools are exposed by the MCP server of Maryland Community Compass, the free neighborhood development platform of the State of Maryland.